A cost-conscious founder has tuned his desktop agent's prompt caching with care. A teammate proposes slipping occasional hints into the conversation so the model remembers its tools, and he asks what that would cost.

Anthropic's May 13, 2026 guide to computer and browser use with Claude describes two such experimental nudges: a batch reminder, about combining actions with `computer_batch` or `browser_batch`, and an advisor reminder, about consulting the advisor tool (beta). Anthropic calls both light-touch context injections, not system-prompt rewrites, and says they cost a few tens of input tokens per append.

The guide attaches a caution that fits his setup. If the system prompt is already long or the cache breakpoints are precisely placed, the developer should weigh whether the lift is worth the added invalidation risk before adding the nudges.